`httpx2.alias_httpx()` restores visibility for instrumentation and mocking libraries that patch `httpx` and miss requests from `anthropic` Python SDK 1.x, which runs on the `httpx2` fork. Call it before those libraries or `httpx` are imported; for instrumentation, that is the top of the application entry point. Switching to some `*-httpx2` instrumentation package is not the fix, and any such name must be verified as a real, populated release before you depend on it.

```python
import httpx2

httpx2.alias_httpx()
# instrumentation imports come after this line
```